The default effort level in Claude Enterprise can be set for a role's default model, and it determines the effort level (how much thinking Claude applies) at which new conversations start. Admins choose either Anthropic's recommended default or a specific level. The default can't be higher than the effort cap for that model, which is the maximum level members are allowed to select.